Right after setting up the starter chatbot from Claude Academy's course "Building with the Claude API", a research assistant named Yuki typed "what do the documents say?" and got a reply. She wondered whether the program had already opened report.txt or spec.md on her behalf.

It had not. At the starter stage, the tools for reading and updating documents have not been built, so whatever comes back cannot have come from them. The reply is the model answering on its own. The course suggests this exact question as practice in telling whether a reply came through a tool or straight from the model. Once the tools exist, the Model Context Protocol (MCP) server will own that work, because it manages document operations, while the MCP client handles Yuki's side of the conversation.